**Q: `/v1/messages` and zero data retention: where does it stand?**

Requests to `/v1/messages`, the endpoint of Claude's Messages API, are eligible for zero data retention, often shortened to ZDR. One condition comes with that status: restrictions apply to Covered Models, the term Anthropic uses for the models that have limits on this eligibility. The eligible traffic is described as standard API calls for generating Claude responses. If the model you plan to call is one of the Covered Models, read those restrictions before treating your `/v1/messages` requests as ZDR eligible without conditions.